**Q: Once I have a group's ID in Zoom SCIM2, I can only read it or delete it, right? No editing?**

Editing is supported as well. The path `/scim2/Groups/{groupId}` in the Zoom SCIM2 API accepts three methods, according to the SCIM2 reference in the Zoom Plugin for Claude (Anthropic's knowledge-work-plugins repository):

```
GET    /scim2/Groups/{groupId}    groupSCIM2Get
PATCH  /scim2/Groups/{groupId}    groupSCIM2Update
DELETE /scim2/Groups/{groupId}    groupSCIM2Delete
```

GET retrieves the group, PATCH updates it, and DELETE removes it. The last column gives each call's operation ID. To change an existing group, send a PATCH, the operation named `groupSCIM2Update`.